For each MCP tunnel, Anthropic trusts a set of certificates. To take one certificate out of that set while its record stays in place, an administrator archives it. In the Claude Admin API, the beta operation that does this is Archive Tunnel Certificate. After the call, Anthropic no longer trusts that certificate for the tunnel, yet the record is kept rather than deleted. Because this Admin API endpoint is deprecated, new integrations should turn to `/v1/tunnels` on the Claude API.